The change that a hill-climb puts into a pull request is only half the value for a Claude-powered app. The other half is the ability to measure a new baseline when the next model arrives, with no need to construct the eval again. That is why `/claude-api hillclimb` recommends committing the eval when it and the flow directory holding the run's files are still uncommitted. The alternatives in this three-way choice are adding the transcripts to the commit or committing nothing, and updated file and size counts inform the decision.